# Code review: missing stop_reason checks in a TypeScript tool runner loop

The submitted change streams a Claude Opus 5.6 conversation through the beta tool runner of the Claude TypeScript SDK, created with `client.beta.messages.toolRunner({ model: "claude-opus-5-6", ..., stream: true })` and Zod-validated `betaZodTool` tools.

```typescript
for await (const messageStream of runner) {
  for await (const event of messageStream) {
    // print events
  }
}
```

**Comment 1.** Nothing reads the finished message. Please call `finalMessage()` after the inner loop and examine `stop_reason` for three cases: `max_tokens` alongside a `tool_use` block, `refusal`, and `schema_enforcement_failed`. Releases of `@anthropic-ai/sdk` older than 0.121.0 execute such a turn's tools regardless.

**Comment 2.** The Zod schema does not replace this check. Tool input cut short by `max_tokens` can still validate, so the loop has to stop before the runner acts on it.

**Comment 3.** On `refusal`, leave the loop. The refusal may have ended a `tool_use` block in the middle of its input.

**Comment 4.** `schema_enforcement_failed` reports that Claude's output never matched the schema. Stop there and do not retry.

Suggested revision:

```typescript
class TruncatedToolInput extends Error {}

for await (const messageStream of runner) {
  for await (const event of messageStream) {
    // print events
  }
  const message = await messageStream.finalMessage();
  const hasToolUse = message.content.some((b) => b.type === "tool_use");
  if (message.stop_reason === "refusal") break;
  if (hasToolUse && message.stop_reason === "end_turn") break;
  if (hasToolUse && message.stop_reason !== "tool_use" && message.stop_reason !== "pause_turn") {
    throw new TruncatedToolInput(`tool input cut off by ${message.stop_reason}`);
  }
  if ((message.stop_reason as string) === "schema_enforcement_failed") {
    throw new TruncatedToolInput("output never matched the schema");
  }
}
```

Any retry wrapper placed around this loop should rethrow `TruncatedToolInput` unchanged, so these turns are not re-issued.